**I assumed that a name-based rule would expand into one target per matching channel. Why don't I see those in the Claude Tag API?**

That assumption doesn't hold. You can attach a Claude Tag Bundle, meaning a named set of access such as connectors and repositories, to channels by name through a rule that covers many channels. The Bundle targets list in the Claude Tag API doesn't show an attachment made to such a rule. Targets report only attachments to Slack channels and Slack workspaces.

For an audit, this means that a short or empty targets list can understate a Bundle's reach. Review the rule attachments in claude.ai alongside the API results. The Claude Tag API is a beta that only Claude Enterprise organizations can use.